**Briefing: where Charm Industrial uses Claude beyond verification**

*Subject:* Claude deployments at the carbon removal company Charm Industrial, as reported in Anthropic's customer case study.

**Selection.** Charm evaluated multiple AI models before choosing Claude. Kevin Niparko, Charm's Head of Product, described the reason as "the optimal balance of intelligence and speed." In his words, "Claude delivers exactly what we need—high intelligence that consistently provides accurate answers without the long wait times we've seen with other models." The case study does not name the Claude model version that Charm evaluated. It says the balance mattered across varied tasks, from analyzing complex geological surveys to generating code for system migrations.

**Chemistry lab.** The lab produces thousands of experimental data points that need rapid analysis. It uses Claude to design experiments and to analyze results faster.

**Geological research.** Information on potential carbon storage sites is fragmented across state and county databases. Claude assembles this data to identify candidate sites. The case study reports a dramatic reduction in the time needed to evaluate new sites and to prepare permitting documentation.

**Field operations.** Claude is integrated into Slack. Field operators can ask about safety protocols, maintenance procedures and technical specifications directly where they work.

**Marketing.** Marketing operations agents powered by Claude manage backlogs, produce blog post drafts and support outbound communications. These tasks previously required dedicated staff time.